Seeing `requires_action` in the `stop_reason.type` of a `session.status_idle` event means that a Claude Managed Agents agent is waiting on a client-side event. Typical answers are a tool confirmation (`user.tool_confirmation`) or a custom tool result (`user.custom_tool_result`). The client handles the request and stays in its stream loop without breaking. There is one exception, for self-hosted sandboxes: if the value arrives when no tool call is pending, there is nothing to answer, and the idle signals that the worker failed.